Four kinds of destination are turned away when a user tries to attach their domain through Claude with WeInc's plugin: shortened links, downloads, addresses that are not https, and fake sign-in pages. Apart from those refusals, any https page can be the target, whether it is a Google Doc, a booking page, a Shopify store, a Linktree or a Notion page. The plugin with these rules is Domain for Anything by WeInc.